**Q: I'm new to the Claude Security plugin for Claude Code. I have an open pull request I'd like scanned for vulnerabilities, and also one suspicious commit. What are the steps for each?**

In both cases, check the code out from your shell first, then ask for the scan at the Claude Code prompt. These scans need Git.

For one of your open pull requests, check out its branch. Here the branch is named `feature-auth`:

```bash
git checkout feature-auth
```

```text
/claude-security scan my branch
```

For a single commit, check out that commit and name it in the request. Here the commit is `abc1234`:

```bash
git checkout abc1234
```

```text
/claude-security scan commit abc1234
```

Before either scan, commit the edits you want included and stash the rest with `git stash -u`.